"IMPORTANT: ALWAYS VIEW YOUR MEMORY DIRECTORY BEFORE DOING ANYTHING ELSE." opens the instruction that the Claude API adds to the system prompt whenever a request's `tools` includes the memory tool, a client-side tool that lets Claude keep files under `/memories` between conversations. Step 1 of that instruction tells the model, for example `claude-opus-5-6`, to use the `view` command of its `memory` tool to check for earlier progress. The developer does not send this text. This `tools` entry triggers it, and no beta header is required:

```json
{"type": "memory_20250818", "name": "memory"}
```